**On Bedrock, my custom tool events have no `evaluated_permission` at all. Am I missing a setting?**

Most likely none of your agent's custom tools declares a policy. With Claude Managed Agents on Amazon Bedrock (beta), an `agent.custom_tool_use` event includes `evaluated_permission` only if one of the agent's custom tools sets a `permission_policy`. That field reports the result of the permission check for a call: `"allow"`, `"ask"`, or `"deny"`.

Custom tools are the ones your own application runs, and each takes its policy in its definition. In the Java and PHP SDKs the two names are `evaluatedPermission` and `permissionPolicy`; in C# and Go they are `EvaluatedPermission` and `PermissionPolicy`. If your Bedrock agent's custom tools set no policy, write your event handler to expect the field to be absent.